`uuid4()` and `crypto.randomUUID()` return a fresh value on each call, so placing one early in the content of a Claude API request silently defeats prompt caching. Request IDs have the same effect there, as do the clock calls `datetime.now()`, `Date.now()` and `time.time()` inside the system prompt. Prompt caching matches the exact bytes of the prompt's prefix, and a value that changes per request leaves no two requests with a prefix in common.

```python
# Python: the prefix is different on every request
system = f"Request {uuid4()} at {datetime.now()}\n" + instructions
```